**Q: What's the commit message format for anthropic-sdk-rust, and who flags a breaking change?**

Commit subjects and PR titles follow Conventional Commits, according to the repository's CLAUDE.md. The forms it lists are `feat(scope):`, `fix(scope):`, `chore` and `docs`. A subject in this style looks like the following:

```
fix(client): close the socket on timeout
```

A `!` or a `BREAKING CHANGE:` footer marks the release as breaking. A breaking release is a major version, or a minor one when the version is below 1.0. Only a maintainer adds either marker, so other contributors leave both out of their commits and PR titles.